Claude Sonnet 4.5, Claude Opus 4.1, Claude Opus 4, and Claude Sonnet 4 have only extended thinking on the platforms that still serve them. Extended thinking is Claude Platform's deprecated `"enabled"` thinking type, in which `budget_tokens` sets a fixed thinking budget. Adaptive thinking is not available on these four models, so a request that needs thinking from them uses the fixed budget.